**Iterating over every `tool_use` block (Claude API, Python SDK)**

The generator expression `(b for b in response.content if b.type == "tool_use")` selects all the tool requests in one assistant turn. A `tool_use` block is Claude's request to call a tool. The Claude Cookbook notebook "Extended thinking with tool use", written for Claude Sonnet 5.5, loops over this generator so that each request gets executed and answered, not only the first. In the snippet, `weather` is the notebook's mock tool function.

```python
for tool_use_block in (b for b in response.content if b.type == "tool_use"):
    tool_result = weather(tool_use_block.input["location"])
```